**A conversation during onboarding: five near-identical agents**

Priya, new to a team that builds on Claude Managed Agents, had called `GET /v1/agents` and found five agents that differed only in small ways. She asked Tomas how to delete four of them.

Tomas said the API has no delete for agents. Besides the list call, there is `POST /v1/agents` to create, `GET /v1/agents/{id}` to read one, `POST /v1/agents/{id}` to update, and `POST /v1/agents/{id}/archive` to archive. Update and get share a path and differ by method.

Priya proposed archiving all four and restoring any that turned out to matter. Tomas stopped her there: archiving is permanent and has no unarchive. The agent becomes read-only, and although its existing sessions continue to run, no new session can reference it. A service that still starts sessions from one of those IDs would lose the ability to do so, and running sessions would give no hint of the problem. Archive is the terminal state, he said, and the team never applies it to a production agent as routine cleanup.

She then asked how the copies could have been avoided. Tomas pointed to the `agent` parameter used at session creation, which takes three forms:

- A string ID runs the agent's latest version.
- An object of type `agent` with an explicit version pins the session to that version.
- An object of type `agent_with_overrides` replaces parts of the configuration for that one session.

Two of the copies had been made to preserve an old prompt, which pinning covers. The other two were model experiments, which `agent_with_overrides` handles without creating another agent that can never be deleted.